"The connection test is green, so the certificates are fine," a site reliability engineer wrote before closing a ticket. The ticket came from a researcher whose sessions in the Claude tab of Claude Desktop on third-party (3P) kept failing against the team's LLM gateway with `SSL certificate verification failed (UNABLE_TO_VERIFY_LEAF_SIGNATURE)`.

The ticket was closed too early. A passing connection test in the app doesn't rule out a missing intermediate certificate on the gateway, because the app can fetch an intermediate certificate itself and Claude Code can't. The test can succeed while Claude Code still fails to find the certificate authority that issued the gateway's certificate.

The engineer should inspect the certificates the gateway actually sends, from a machine that connects to it directly. If the intermediate is absent, the gateway or its load balancer needs to send the full chain. An untrusted private CA can cause the same message.